**Another admin insists our Azure subscription was never added in the Verification Portal, but I began linking it this morning. Who's right?**

You both are, provided that verification hasn't succeeded yet. Anthropic's Verification Portal saves a linking attempt only in the browser of the admin who started it, until verification succeeds. During that time, other admins see the account as not linked. This holds for AWS accounts and Google Cloud projects too.

To finish, use the browser where you began, open the account from the **Linked accounts** page, and check its status. Click **Continue verification** if it reads **Waiting for verification**, or **Retry verification** if it reads **Verification failed**.